# When the gateway's proxy rejects a Claude Code request

A rejection from a token-checking proxy in front of a Claude apps gateway calls for two checks. One is the proxy's list of exempt paths, meaning the browser sign-in and telemetry requests it should accept with no header. The other is a failure in the script that prints the header. To test acceptance in the first place, sign in with `/login` from a developer machine and submit a prompt. The script in question is the one named by `customHeadersHelper` (Claude Code v2.1.341 or newer).